### An Admin still sees no organization

**Asked by an experienced integrator:** The person definitely has the Admin role, yet the Claude linked billing approval page offered nothing and we received `access_denied`. What else empties the list?

**Answer:** In Claude Platform OAuth linked billing (beta), lacking the Admin or Billing role is one cause among four. Check the other three:

- Your app is live, and the organization that owns it is the only one the person has.
- Every organization the person has is of a kind that can't link.
- The user profile you sent is linked to an organization that this person can't approve for. This case might return `user_profile_already_linked` instead.

For each, `access_denied` reaches your redirect URI when the person clicks the button that returns to your app.